Workload authorization grants (beta) in self-hosted Claude Managed Agents get an OAuth access token for an agent by way of a signed JWT that identifies the agent, not a user. Whoever can start that agent's sessions, or send messages to them, uses the agent's access. Consider who those callers are before you set up grants.